**Writing a teardown script for Claude Managed Agents. Each run uploads a couple of CSVs and starts a session. What does the script need to remove?**

Two kinds of resource, through two separate API operations. Delete the session, which is the running agent instance whose transcript persists until you remove it. Then delete the CSV files on their own, because in Claude Managed Agents (beta) files you uploaded are deleted separately from sessions. A script that only deletes sessions has skipped the file step. Neither deletion has a waiting period: sessions and uploaded files can both be deleted through the API at any time.